**Doesn't the `-all` flag on `cma-server-admin list-keys` cover my whole deployment in one call? Checking worker keys after restoring self-hosted Claude Managed Agents from a backup.**

Don't treat one call as complete. The command takes an environment ID in `-env`, so the check after a restore runs once per environment. Get the IDs from `ant beta:environments list`, then run this for each one from the old archive's top directory:

```bash
echo "$ANTHROPIC_API_KEY" | ./cma-server-admin list-keys \
  -base-url http://127.0.0.1:8400 -env env_01595EKxaaTTGwwY3kyXdtbs \
  -key-file - -all
```

These are environment keys, the ones that workers authenticate with. In the results, look for keys that you revoked after the backup, which work again, and for keys that you created after it, which are gone.